**Glossary for a preserved-thinking migration on Claude Platform**

**Preserved thinking.** A check, on Claude models that support it (Claude Fable 5.2 and Claude Sonnet 5.5 among them), that a replayed `thinking` block still matches the `system` prompt, `tools` and messages it was produced under.

**Managed history.** Conversation history that Claude Code, claude.ai or Claude Managed Agents keeps for you. Such applications have nothing to migrate. History kept by the Claude Agent SDK qualifies on one condition: the system prompt passed to the SDK stays the same.

**Traffic class.** A distinct path that builds requests in its own way, such as interactive chat or a background agent loop. Two classes remain separate harnesses even on a single API key, and profiling, fixing and validating are repeated for each.

**`thinking_mismatch_allowed`.** A response entry for a thinking block that failed the check while its request went through without an error. It appears once per failed block when the request sends the `thinking-binding-controls-2026-08-01` beta header and leaves out the `prefix_mismatch_behavior` field.

**"Not evaluated" line.** A line in the output of the probe script `drop_block_probe.py`. When a captured request ends in an assistant prefill, the script does not convert it, Claude Fable 5.2 answers with a 400, and that 400 shows here.

**Drop count.** The number of thinking blocks dropped. It is a measurement in its own right, which is why a project lacking an eval can still migrate and can safely propose every fix that removes an edit to the history.

**Minimal eval.** The next step for a project without one when a fix would change behavior. Three kinds do: replacing the compaction scheme, dropping thinking at a boundary, and altering what Claude is told or trusts.